Tracked files can appear as deleted when Claude Code runs `git` with Bash sandboxing on, on Linux and WSL2. The cause is a repository that tracks files inside a folder the sandbox hides, such as a credential folder hidden by default. Git can't see them from inside the sandbox and reports them as gone. That apparent removal can end up in your history through `git commit -a`.